Validation code that insists on a `nonce` in every ID token will fail after a token refresh in the beta for signing in with Claude. Tokens issued at that point never contain `nonce`, and they also lack `amr`, `email_verified`, and `auth_time`. What carries over is `sub`, so the account can still be matched to the person who signed in. Such a token is an ID token from a refresh, and it appears in the response only if `openid` is among the refresh's scopes. Don't check `nonce` on it.